The Type plugin for Claude, which connects Claude to the shared team workspace Type, lists sixteen tools whose names begin with `type_apps_`. Its Claude marketplace listing, which also says the plugin can build apps and dashboards, gives them in this order:

```
type_apps_checkout
type_apps_deploy_development
type_apps_get_access
type_apps_get_build
type_apps_get_publish_approval
type_apps_list
type_apps_logs
type_apps_prepare
type_apps_publish
type_apps_publish_first
type_apps_resolve
type_apps_resolve_session
type_apps_save_source
type_apps_scaffold
type_apps_set_access
type_apps_share
```